A snapshot pair, `<name>.before.<ext>` plus `<name>.<ext>`, holds the before and after versions of one edited file in a Claude app eval run with the claude-api skill. The pair is dropped into the directory of a non-baseline variant (`v1`, `v2`, ...), with one pair for every file that was edited. The eval report depends on these pairs for its cumulative diff versus the baseline, and that diff is unavailable without them.